Copying Anthropic's Python unlink sample into a genealogy research helper, a developer hits a missing environment variable and wonders what file it should point to.

When a Claude Platform OAuth app (beta) unlinks a customer through `auth.claude.com`, it authenticates with a client assertion, a JWT for the app's **Expected audience**. `CLIENT_ASSERTION_FILE` names the file holding that JWT. In samples that show `YOUR_CLIENT_ASSERTION_JWT`, the JWT is pasted over that placeholder.

```python
import os
from pathlib import Path

import httpx2  # comes with the Anthropic SDK

assertion_file = Path(os.environ["CLIENT_ASSERTION_FILE"])

response = httpx2.post(
    "https://auth.claude.com/v1/oauth/revoke",
    json={
        "connection_id": "ocon_01HV9Z",
        "client_id": "clid_01ABcDeFgHiJkLmNoPqRsTuV",
        "client_assertion_type": "urn:ietf:params:oauth:client-assertion-type:jwt-bearer",
        "client_assertion": assertion_file.read_text().strip(),
    },
    timeout=10,
)
```

This ends that one connection, which stops new requests that bill the customer until the app exchanges the code of a new approval.